Nothing looks wrong until the first Claude API call, which then fails because a file cannot be found. In a Workload Identity Federation setup, that timing comes from the Anthropic SDK waiting until exchange time to open the JWT file. The path it was given does not exist, so check for an unmounted projected-token volume or a path that differs from the real one. The path comes from `ANTHROPIC_IDENTITY_TOKEN_FILE`.